Three people in a medical monitor's trial were randomized and then withdrew consent before taking any study drug. For her next protocol, she wonders whether the efficacy analysis can leave out participants who never got a dose.

The clinical-trial-protocol skill from Anthropic's anthropics/healthcare repository offers a population for this case, included only if applicable: the modified Intent-to-Treat (mITT) population. It covers all randomized participants who received at least one dose of study intervention. Those randomized but never dosed, such as people who withdraw consent before dosing, are excluded.

The skill allows mITT in two roles. It may be the primary efficacy population if the protocol specifies so, or it may serve as a supportive efficacy analysis. Choosing it as primary requires a written rationale, and the skill's example is "Participants never dosed have no opportunity to benefit". Otherwise the primary population is ITT, meaning all randomized participants.